Consider a team with one developer on macOS, one on Linux and two on Windows, where one Windows developer works natively and the other works inside WSL, the Windows Subsystem for Linux. All four can use the same coding assistant from Anthropic in their terminals, because every one of those environments is supported. That assistant is Claude Code.